Two modules of the `anthropic` crate, the beta Rust SDK for the Claude API, export a type named `MessageCreateParams`, and the import path decides which one a program gets. Regular requests use the one in `anthropic::types::messages`. Requests for beta features need the one in `anthropic::types::beta::messages`, where most neighbors, such as `BetaMessageParam`, are easier to recognize by their `Beta` prefix. Types from that beta module are what `client.beta().messages()` accepts.

```rust
// For client.beta().messages()
use anthropic::types::beta::messages::{BetaMessageParam, MessageCreateParams};
```